**I run a bot that sorts bug reports, many with screenshots, and caching is already enabled. Has anything similar been tested for further savings?**

Something very close has. Anthropic ran an issue-triage agent through 20 real bug reports with screenshots from a public repository, and through a longer variant of the same job with 2.6 times the tokens. The measurement used an earlier Claude model. With prompt caching on, two input-trimming levers cut the cost of both runs further: image resizing, which right-sizes vision inputs such as your screenshots, and tool search, which loads tool definitions only when needed.

Both are worth trying on your bot. They interact with the cache, so compare total run cost and use cache diagnostics to confirm that the cached prefix survives each change.